**The six steps of the Session Join Pattern**

The Zoom plugin's Session Join Pattern for the web Zoom Video SDK numbers its steps from one to six. The code creates the client, initializes it, joins the session, gets the media stream, sets up event listeners and finally reads the current user. The fourth step carries a warning in capitals: the stream is fetched "ONLY AFTER JOIN!". `setupEventListeners` is a function that the example defines itself.

```javascript
client = ZoomVideo.createClient();                                            // 1
await client.init(config.language, config.dependentAssets, config.options);   // 2
await client.join(topic, signature, userName, password);                      // 3
stream = client.getMediaStream();                                             // 4
setupEventListeners();                                                        // 5
const currentUser = client.getCurrentUserInfo();                              // 6
```